Routine letters at a law school clinic, such as confirming an appointment, requesting documents or giving a status update, can be produced from templates in Anthropic's legal-clinic plugin (anthropics/claude-for-legal) with `/client-letter [type]`. Updating a particular reader on a case is handled separately: the summary is shaped for whoever will receive it, whether client, professor or court, and the command for it is `/status [audience]`.